Automatic model switching re-runs a blocked Claude Fable request (Fable 5.2, Fable 5.1, or Fable 5) on another Claude model in the same conversation, a step called a fallback. The user sees a notice explaining that the model switched, and the response is labeled with the model that answered. In Claude apps the feature is active by default and is enabled the first time a user selects a Fable model. In the API it is not on by default and must be configured.